**Win-back drafts in review-reputation**

The review-reputation skill in Anthropic's Small Business plugin tells Claude to ask a question before drafting a win-back message, meaning a note intended to bring a lapsed customer back. Claude asks the owner what is on the table: an offer, a plain note, or a call from the owner. It then drafts only inside that answer. The skill warns that an unauthorized discount is a commitment the owner must honor once it lands, which turns a churn problem into a margin problem.